**Worked example: dismissing the only finding with a fix**

Suppose a repository runs the pull request review crew (`pr-review-crew` in anthropics/claude-quickstarts) in enforce mode. The crew files finding B2 on a pull request and opens a stacked pull request from `review-crew/pr-N` holding the fix.

The author looks at the stacked pull request and sees no checks. It was opened with the Actions token, so its workflow run is waiting as "Action required" with no jobs. Checks appear once a person approves that run, pushes to the pull request, or closes and reopens it. The author considers adjusting the fix on that branch, then commits elsewhere, because the crew rewrites `review-crew/pr-N` on each run.

A colleague with triage access posts a dismissal, and it does not count. Dismissing takes write, maintain or admin access, and bots are excluded as well. The author has write access and is allowed to dismiss, but first writes "Thanks" ahead of the command. That fails too, since the command must start the comment's first line. Fixing the comment by editing would not help, because an edited comment does not count. The author posts a new one:

```
/crew dismiss B2 this input is rejected earlier
```

B2 was filed before this comment was written, so the dismissal applies. Had the author tried to dismiss B3 in advance, it would not have applied. A further comment about B2 would replace this one.

On the next push B2 leaves the offer. No fix remains, so the crew closes its own stacked pull request with a comment saying why. It would do the same if a later push offered its fixes as suggested changes. The name B2 is never given to a new finding.